Session deletion in Claude Code changed in v2.1.211 for a background session whose worktree git no longer recognizes. The delete began succeeding, leaving the worktree directory on disk and naming its path, where every attempt had been refused before. Deletes that were still refused began showing the reason on the session's row in agent view, the research-preview `claude agents` screen. The reason included the underlying git error when the worktree couldn't be removed, instead of the row silently reappearing.